**Turning nested usage or cost data into a CSV file**

External analysis tools want flat rows, while Anthropic's Usage & Cost Admin API returns pages of time buckets that each hold several results. The Claude Cookbook's Python approach makes one dict per result, across all buckets and pages, and hands the list to `csv.DictWriter`. An empty list produces no file; in that case widen the date range or check whether there is recent API usage. Below, `responses` holds the parsed `cost_report` pages.

```python
import csv

rows = [
    {"date": bucket["starting_at"][:10], "description": result.get("description", "")}
    for response in responses
    for bucket in response.get("data", [])
    for result in bucket["results"]
]
if rows:
    with open("cost_data.csv", "w", newline="") as csvfile:
        writer = csv.DictWriter(csvfile, fieldnames=rows[0].keys())
        writer.writeheader()
        writer.writerows(rows)
```